Listing the files in a directory or running one grep is narrow, clearly bounded work, and an agent built with the Claude Agent SDK can do it more cheaply and more quickly when it reasons less. The way to ask for that, in Python or TypeScript, is to lower the `effort` level. Fewer tokens are then used in each turn of the agent loop. The level can be set for the whole session in the `query()` options or for a single subagent on `AgentDefinition`, as long as the model supports the effort parameter.